**Training data sources that may contain personal data**

Anthropic's training data for Claude has four sources that may contain personal data:

1. Information that is publicly available via the Internet.
2. Datasets that Anthropic obtains under commercial agreements with third-party businesses.
3. Data provided by Anthropic's users or by crowd workers.
4. Data that customers allow Anthropic to use to improve Claude, such as Claude Code sessions from the Development Partner Program.

Anthropic gives this list in its explanation of model training for commercial products such as Claude for Work and the Anthropic API.